An analytics assistant built on Claude draws sales charts. Its developer saves every chart from eval runs into one shared folder, using absolute paths from her laptop, and she is unsure where these files should live for the report.

The Claude API eval hill-climbing workflow keeps each round's variant of the app in its own directory, such as `baseline/` or `v2/`. An output artifact is written to disk under that variant directory. A chart from round 2 could therefore go in `v2/out/`. The attachment on the trace turn that produced the chart then points to the file with a `ref` relative to the flow root, the directory that contains the variant directories:

```json
{"role":"assistant","content":"...","attachments":[{"kind":"svg","ref":"v2/out/case_3.svg"}]}
```

The path begins at `v2/`, with no machine-specific prefix. The full report viewer follows it to render the chart below that turn, and with the lite report the reviewer opens the same path directly.